Twice this week, Callum ran out of allowance in the middle of a game-engine debugging session. He wants to see the limit approaching and know when it lifts.

Claude Code's status line can show both. It is a bar at the bottom of Claude Code that runs a script, gives it session JSON on stdin, and displays the output. `rate_limits.five_hour.used_percentage` and `rate_limits.seven_day.used_percentage` give the share of the 5-hour and 7-day rate limits consumed, from 0 to 100. `rate_limits.five_hour.resets_at` and `rate_limits.seven_day.resets_at` give each window's reset time in Unix epoch seconds, so the script converts them to a readable time.

```python
import json, sys, time
limits = json.load(sys.stdin).get("rate_limits", {})
for key in ("five_hour", "seven_day"):
    w = limits.get(key)
    if w:
        when = time.strftime("%a %H:%M", time.localtime(w["resets_at"]))
        print(f'{key}: {w["used_percentage"]}%, resets {when}')
```